**Which field holds an agent's base system prompt in Ruby, Go and C#?**

*We have services in three languages talking to Claude Managed Agents. A teammate says the base prompt is whatever the latest `system.message` contained, and I can't find a plain `system` argument in our Ruby code. Who's confused?*

The top-level system prompt in Claude Managed Agents (beta) is set on the agent definition, not by session events. The field is named `system`, with spelling differences in some SDKs:

| Language | Field |
|---|---|
| C# | `System` |
| Go | `System` |
| Ruby | `system_` |

In Ruby, look for the trailing underscore. Your teammate's belief is mistaken: a `system.message` event, on models that support it, appends content to the session's system context as a `role: "system"` turn. It doesn't replace the prompt that the agent definition sets.